Before changing an ElevenAgents agent, a user can get an estimate of large language model (LLM) usage and cost without leaving Claude. The same chat can be used to look back at what the voice and chat agents have been doing, by reading transcripts, reviewing conversations and exploring the topics they handle. All of this comes from the ElevenLabs plugin in the Claude marketplace, whose tool list includes `agents_calculate_llm_usage`.